An early end of Claude Code's built-in safety check, which Anthropic can apply to an organization's Code sessions when its LLM gateway forwards requests to the Claude API, has a limited reach in Claude Desktop. It doesn't affect tasks or scheduled tasks in the Claude tab. It also doesn't affect sessions in which the model provider answers that it doesn't run the Auto mode review or has turned the review off.